**Q: I'm new to administering a Claude API organization and keep seeing "service account" mentioned. What is it exactly? Is it a bundle of permissions?**

A service account in the Claude API is a named, non-human identity within your organization, meant to represent a workload and not a person. Workload identity federation rules target it.

It is best understood as a pure identity: a name plus an organization. Authorization lives on whatever references the service account, namely the federation rules. The account does record an org-level role in `organization_role`, either `developer` or `admin`, and a token with the `org:admin` scope can do only what the service account's roles allow. You create one with `POST /v1/organizations/service_accounts`, giving it a slug name such as `ci-deploy-bot`.